This Claude Code error concerns subscription logins:

```text
Your organization has disabled Claude subscription access for Claude Code · Use an Anthropic API key instead, or ask your admin to enable access
```

It means the API isn't accepting subscription logins for your Claude organization. You can't turn subscription access back on with local settings, environment variables, or CLI flags. The message's own hint gives the two routes forward, an API key or the admin.